**Q: Reading through the Claude for Manufacturing quoting chain, I noticed Claude has to open each sub-skill's file again before every step. Isn't that redundant if it already knows roughly what they do?**

The `rfq-to-quote` skill treats it as necessary. It tells Claude to load each member skill's SKILL.md before running that skill's step, and to produce what the member skill produces. The members are `customer-inquiry-intake`, `data-consolidate` and `quote-build`. Its reasoning is that a chain pricing from memory of its members drops exactly the rules that make the price defensible: the hours ladder (the `hours-ladder.md` reference in `quote-build`), the default variance threshold and the outbound check.